**Projects on Go 1.24 or older can't take the `2026-10-21` SDK release**

A project on a Go version below 1.25 has to raise it before adopting the Anthropic Go SDK release for Claude API version `2026-10-21`, because Go 1.25 or newer is required. The upgrade also takes away two identifiers, so search the code for them and delete each use: `vertex.DefaultVersion` and `bedrock.DefaultVersion`.